**Docstrings and type hints in an MCP tool**

The docstring and the type hints of a tool written with the MCP Python SDK carry different kinds of information to Claude. The docstring becomes the tool's description, so it holds facts about the whole tool, such as a room finder returning no equipment details. Type hints become the `inputSchema`, so they hold facts about single inputs, such as the 24-hour clock used by `hour`.

```python
from typing import Annotated
from pydantic import Field

@mcp.tool()
async def find_available_rooms(
    day: date,
    hour: Annotated[
        int, Field(description="Start hour on a 24-hour clock (2 p.m. is 14).")
    ],
    people: int = 1,
) -> dict[str, Any]:
    """Find rooms that are available for one hour and seat enough people.

    It returns each room's ID, name, and seat count but no equipment details.
    """
    ...
```